Nobody at a bakery chain ever configured the new allergen-label add-on individually, yet adding it for the kitchen's Slack channel is refused. Another untouched add-on from a different catalog went in without trouble.

A marketplace default can explain the difference. In the Claude Tag API (beta, Claude Enterprise organizations only), adding a plugin to a Bundle (instructions and access attached to Slack channels or workspaces) is blocked by a `not_available` value that an administrator chose. That choice can sit on the plugin itself. For a plugin with no organization-wide setting, it can also sit on the marketplace's default. Either way, the request returns `400` with `plugin_not_available`.

The value alone proves nothing. A plugin can display `not_available` merely because no one ever selected a setting, and such a plugin remains addable. The developer should ask whether an administrator set the marketplace's default.